Hamza Nunez, an IT lead, supports engineers who drive their Claude Code sessions from elsewhere through Remote Control. He has two questions: whether launching it from the command line skips the company gateway check, and how soon a closed session stops looking available.

Claude Code 2.1.235 answered the first. The `claude rc` command now applies the same enterprise-gateway availability check as interactive startup, so both ways of starting go through that check.

Claude Code 2.1.236 answered the second. Remote Control now marks a session offline within seconds when the CLI exits or when its terminal closes. If an engineer shuts the terminal window, the session shows as offline shortly after. Hamza gets both behaviors by moving his team to 2.1.236.